# Design note: who controls MCP tool loading in Claude Code

Claude Code's tool search defers MCP (Model Context Protocol) tool definitions until they're needed. Several parties influence what loads and how much text reaches Claude.

## The server author

An author works per tool, setting `"anthropic/alwaysLoad"` in the tool's `_meta` object. This `tools/list` entry requests upfront loading:

```json
{
  "name": "search_tickets",
  "description": "Searches the ticket tracker by keyword",
  "_meta": {
    "anthropic/alwaysLoad": true
  }
}
```

## The person adding the server

A user works per server, with `alwaysLoad` in the server's configuration entry, and that setting can override the author's. The author prevails in one narrow case. On Claude Code v2.1.285 or later, a tool marked `"anthropic/alwaysLoad": false` remains deferred under a configured `"alwaysLoad": true` when the server is provided by a plugin, supplied by an Agent SDK application, or passed with `--mcp-config`. Servers added any other way load that tool upfront.

## The organization

Outside the desktop app's Code tab, `CLAUDE_CODE_DISABLE_EXPERIMENTAL_BETAS` keeps tool search off, and a user who sets `ENABLE_TOOL_SEARCH` can't reverse that. Managed settings can: on v2.1.227 or later, an organization is able to keep tool search on while the variable is set. Whether this works depends on how people sign in and connect.

## Anthropic-hosted servers

Users can change where Claude Code cuts tool descriptions and server instructions by setting `CLAUDE_CODE_MAX_MCP_DESCRIPTION_LENGTH` to a character count on v2.1.280 or later. That control has no effect on some of the servers Anthropic hosts at `api.anthropic.com`, whose descriptions and instructions reach Claude uncut.